`hookSpecificOutput` is the nested object in a Claude Agent SDK hook's return value that holds `hookEventName`, `permissionDecision` and `permissionDecisionReason`. A hook is a callback that runs your code on an agent event, such as `PreToolUse` before a tool call. `systemMessage`, the message shown to the user, does not go inside `hookSpecificOutput`. It sits beside it at the top level, as this Python return value shows:

```python
return {
    # Top-level field
    "systemMessage": "Remember: system directories like /etc are protected.",
    # Nested fields
    "hookSpecificOutput": {
        "hookEventName": input_data["hook_event_name"],
        "permissionDecision": "deny",
        "permissionDecisionReason": "Writing to /etc is not allowed",
    },
}
```